**Choosing the topic of a channel's next YouTube video**

Topic selection and evidence-based briefs are the intended uses of one component in the vidIQ plugin for Claude. Working with an authorized YouTube channel, it considers channel fit, competitors, outliers, search demand, and trend timing, and from those five factors produces a ranking of original opportunities for the next video. vidIQ's listing calls this component `vidiq-next-video-planner`.